A travel-planning assistant holds chats that run for dozens of turns. Its developer wants to stop resending the full history and is listing what must change in the app's Claude Messages API requests.

Message threads, a beta feature, handle this by keeping the conversation on the server for a short time. Two additions are needed: the `thread` parameter in the body, and a beta header, which the request must send. The header value is exactly:

```
message-threads-2026-08-12
```

The first request carries the full conversation, `system` and `tools`, plus this field:

```json
"thread": {"type": "create"}
```

Later requests also send the beta header. They leave out `system` and `tools`, include only the messages since the previous response, and point back to that response:

```json
"thread": {"type": "continue", "previous_message_id": "<previous id>"}
```

Each new response `id` is used for the following turn.